**Q: New here. How do I ask for one particular day of project activity, and will today's numbers be there?**

Pass `date` to the Claude API's Get Chat Project Usage endpoint (`GET /v1/organizations/analytics/apps/chat/projects`, which needs Claude Enterprise and a `read:analytics` key). The value is a UTC day written as YYYY-MM-DD, and 2026-01-01 is the earliest accepted.

```bash
curl "https://api.anthropic.com/v1/organizations/analytics/apps/chat/projects?date=2026-03-02" \
    -H "Authorization: Bearer $ANTHROPIC_API_KEY"
```

Don't count on today's figures. Data usually trails by one day, though the lag depends on the query. If you request a day that is too recent, the error tells you the latest day available. Figures for a day can also be revised by a few percent in the days that follow.